It is Monday and Keiko, the only support specialist at a furniture rental company, faces a long queue of open cases. Some need a reply to the customer, some need a private comment for the delivery team, and one phone complaint hasn't been logged at all.

Her company uses the Chatbase help desk, and the official Chatbase MCP server connects that workspace to Claude. For help desk ticketing, it lets Claude search, read, create and update support tickets, reply to customers, add internal notes, and check teams and statuses. So Keiko can ask Claude to find the tickets about late deliveries, reply to those customers, leave an internal note for the delivery team, and create a ticket for the phone complaint. The server's ticket tools include `chatbase_list_tickets`, `chatbase_create_ticket_message` and `chatbase_update_ticket`. What Claude may change depends on the permissions she chose per resource.